The Models API is the part of Claude Platform that lets a program look up a model's limits and capabilities. It can be used for Claude Sonnet 5, whose model ID on the Claude API is `claude-sonnet-5`. A developer can have application code query the Models API for this information about Claude Sonnet 5 instead of copying the values by hand from a specification table.